**Deleting a session in agent view and its worktree**

Deleting a session in Claude Code's agent view (research preview) also removes the git worktree that Claude created for it. For a session that edited files in its own worktree, commit the changes before you delete it. The removal has exceptions: some worktree directories stay on disk after their sessions are gone, and those leftovers can cause `.claude/worktrees/` to fill up. Agent view is the screen for background sessions that you open with `claude agents`.